Juno, an AI health assistant for chronic illness built on Claude, serves many people who are dealing with several conditions together. Anthropic's case study on Juno reports that half of its users manage more than three conditions at once. The app draws on daily conversations, along with the medical history and biometrics that users bring in, to produce symptom patterns and doctor-ready summaries.